Choosing a default was the last open item on Lerato's list. Her MCP server pushes chat messages to callback URLs, and she couldn't decide whether registrations should last seconds, hours or weeks before needing renewal.

The MCP Events Extension (SEP-3415, 2026-10-05) recommends finite webhook TTL (time to live) grants from a few minutes up to about a day, which covers most deployments. The server expresses its grant as `refreshBefore` in the `events/subscribe` response. The reasoning is an asymmetric trade-off. A short TTL costs refresh traffic, which scales as O(1/TTL) and is negligible at any reasonable value. A long TTL costs subscription storage and slower reclamation of abandoned subscriptions, which scale as O(TTL).

The range is guidance, not a ceiling. A client may suggest more through `ttlMs`, and Lerato's server MAY honor it.